# Troubleshooting: XML Errors and Slow Runs in the Claude Cookbook RAG Evaluation

This entry applies to the end-to-end evaluation in the Claude Cookbook guide "Retrieval augmented generation" (July 2, 2024). Its recorded run generated answers with Claude 3 Haiku and graded them with Claude 3.5 Sonnet.

## Symptom: a parsing error appears in the log

```
ERROR:root:XML parsing error: mismatched tag: line 9, column 182
```

The judge model compares each Generated Answer with a Correct Answer and responds in XML. A `<content>` element wraps an `<explanation>` and an `<is_correct>` value of `true` or `false`.

In the recorded run, this error was logged for a response whose explanation mentioned `<examples>`, `<thinking>` and `<answer>` as literal text, with no closing tags. The question was itself about XML tags. Its reference answer says that pairing XML tags with other techniques yields "super-structured, high-performance prompts", and it names multishot prompting in `<examples>` tags and chain of thought in `<thinking>` and `<answer>` tags. The judge repeated those tag names while explaining its verdict.

The error did not end the run, which moved on to the next question. When you see it, read the printed explanation and look for bare tag names.

## Symptom: the run is slow or hits rate limits

Slowness is expected. The recorded evaluation worked through 100 questions at about 6 seconds apiece and reported a running score along the way:

```
Processed 20/100 questions. Current Accuracy: 0.6000
```

The guide warns that the evaluations mirror a production system and can take a while. A full run may also hit rate limits, depending on your usage tier. Consider skipping the full end-to-end evaluation if you need to conserve tokens.